`/context` is the Claude Code command at the center of a ten-minute cleanup described in Anthropic's webinar "Maximizing Value from Claude Code".

```
/context
```

Running it shows what CLAUDE.md and MCP servers add to every turn. The user then cuts whatever doesn't belong. According to the webinar, this stops payment for startup context that goes unused, and the cleanup pays off in every session afterward.